**`setTracerProvider` plus `buildAndRegisterGlobal()` before a plain Anthropic client**

`setTracerProvider(tracerProvider)` on `OpenTelemetrySdk.builder()`, completed by `.buildAndRegisterGlobal()`, registers a tracer provider globally for Anthropic Java SDK tracing. The registration must come before the first call that should be traced. The client in this setup is simply `AnthropicOkHttpClient.fromEnv()`. An `OpenTelemetrySdk` built in code has no propagator, so the chain also sets one.

```java
OpenTelemetrySdk.builder()
    .setTracerProvider(tracerProvider)
    .setPropagators(ContextPropagators.create(W3CTraceContextPropagator.getInstance()))
    .buildAndRegisterGlobal();

var client = AnthropicOkHttpClient.fromEnv();
```